**Q: Okay, I've just connected Bird to Claude and I'm staring at an empty chat. What's a sensible thing to ask first?**

Bird's Claude marketplace listing suggests two starting prompts. The general one is "Send me a test email and tell me the moment it's delivered." That request tries out sending and the delivery timestamp that Bird says it returns. If you are building an agent, Bird suggests a different opener: "Claim yourself an email address and reply to whatever arrives." That one uses the ability Bird describes for Claude to claim a durable email address for its agent in one call and answer the mail that comes in.